Mei leads a small team launching a shopping assistant for a cosmetics brand. She wants one model talking to customers and wants to pick separately the model that pulls information out after each turn ends. She needs to know whether these are distinct settings.

They are, in Anthropic's anthropics/commerce-agents repository. `BaseAgentConfig`, in `commerce_common/config.py`, carries two model fields. `model` runs the turn loop, in which the model reads the cached prompt, calls tools, and ends with text plus presentation calls. `memory_model` runs the post-turn extraction, the step that happens after the turn.

Mei sets `model` for the conversation and `memory_model` for the extraction. The commerce-architecture skill of the commerce-builder plugin does not prescribe values for them; its instruction is "Choose the values with your own evals."